**Decision guide: which Java call handles a GitHub repository in Claude Managed Agents?**

Managed Agents treats a GitHub repository as a session resource, something mounted into a session at a chosen path. The session calls sit under `client.beta()` in the Java SDK.

**You need one repository in a new session.** Attach it during `sessions().create(...)` with `.addResource(...)`, using an agent, environment and vault that already exist:

```java
var session = client.beta().sessions().create(SessionCreateParams.builder()
    .agent(agent.id())
    .environmentId(environment.id())
    .asyncTools(BetaManagedAgentsSessionAsyncToolsEnabledParams.builder().build())
    .addVaultId(vault.id())
    .addResource(BetaManagedAgentsGitHubRepositoryResourceParams.builder()
        .url("https://github.com/org/repo")
        .mountPath("/workspace/repo")
        .authorizationToken("ghp_your_github_token")
        .build())
    .build());
```

**You need several repositories.** A session accepts more than one. Build a `BetaManagedAgentsGitHubRepositoryResourceParams` for each, pass each to `SessionCreateParams.Resource.ofGitHubRepository(...)`, and put the results in a `List.of(...)`.

**You are deciding where a credential goes.** Store the GitHub MCP credential in a vault, the platform's credential store, and link it with `.addVaultId(vault.id())`. Put the repository's own GitHub token in the resource's `.authorizationToken(...)`.

**You need the ID of a repository that is already mounted.** Call `client.beta().sessions().resources().list(session.id())`, then convert an entry of the result. With the result stored in `listed`, the expression `listed.data().get(0).asGitHubRepository().id()` reads the ID of the first entry.

**You have a new token for a mounted repository.** Keep the session and call `client.beta().sessions().resources().update(...)`, giving the resource ID first and then a `ResourceUpdateParams` built with `.sessionId(session.id())` and `.authorizationToken("ghp_your_new_github_token")`.